A fund administrator needs a spreadsheet of cost figures for month-end and does not know which exports his TRES Finance account offers.

The tres-cost-basis skill in the TRES Finance plugin for Claude Code handles this with two queries. The first lists the available exports:

```graphql
query AvailableReports {
  availableReportTypes {
    name
    exportType
    entitiesType
    llmDescription
  }
}
```

The export is then triggered through the `organizationBalance` query, which accepts `exportName`, `exportFormat`, `currency` and `outputFormat`. The skill's example variables are:

```json
{
  "exportName": "Cost Basis Stack Per Asset - April 2024",
  "exportFormat": "COST_BASIS_STACK_PER_ASSET",
  "currency": "usd",
  "outputFormat": "XLSX"
}
```

Here `exportFormat` carries the report type and `outputFormat` the file format. The download link comes from a separate `report` query, once its status is `"DONE"`.